To learn which model was chosen for a given chat, such as `claude-opus-5`, a client can read the chat's metadata from the Claude Compliance API with `GET /v1/compliance/apps/chats`. Some legacy chats never had this recorded, and for them the value may be null instead of a string. The field that carries it on each chat object is called `model`.